**Q: We depend on a niche system that isn't among the integrations for Claude for small business. Can it be wired in, and would Claude be able to alter our records?**

Usually it can be connected, according to Anthropic. You tell Claude what the system is and what you need from it, and Claude builds the connection so that your other workflows can use that data. The new connection is read-only to start, and any changes wait for your approval. When connecting the tool, Claude asks your approval for what it can read and what it can change. Anthropic says "usually," so a connection isn't promised for every system.